**Q: Is it correct that the CoCounsel plugin in the Claude for Legal repository comes from Thomson Reuters?**

That's correct. `cocounsel-legal` is from Thomson Reuters, and it provides Westlaw Deep Research via the CoCounsel Legal MCP, where MCP stands for Model Context Protocol. You'll find it in the `external_plugins/` directory of the anthropics/claude-for-legal repository:

```
external_plugins/
  cocounsel-legal/
```

That directory holds partner-built plugins, and their vendors maintain them. It is separate from the plugin directories at the top level of the repository, such as `litigation-legal` and `commercial-legal`.